**How Claude Agent SDK structured outputs handle a schema mismatch**

Structured outputs, the Claude Agent SDK feature that returns JSON validated against a developer-defined schema, include a recovery step. When the model's output doesn't match the schema, the SDK tells the model to retry. The mismatched attempt is dealt with inside the SDK, so the developer never sees malformed JSON. What reaches the application is output that has passed validation.